**Edited the instructions that build our LLM-generated search index, rebuilt it, and the eval score moved. Safe to credit the edit?**

Not yet. A fixed prompt is identical on every run, but a generated index is a stochastic output: building it twice from the same instructions can give two different artifacts. The score change may come from the rebuild itself.

In a cost-reduction search for a Claude-powered app, an artifact of this kind, whether a built index or a wiki, needs its build variance measured before any edit is judged. The tool is a no-change rebuild control. Regenerate the index with nothing altered, evaluate it, and see how far the results move. Only after you know that variation can you tell whether your edited build differs by more than rebuilding alone would produce.